Beta status for interleaved thinking, Claude's reasoning between tool calls in the Messages API, applies to both Claude Opus 4.5 and Claude Haiku 4.5 on Claude Models on Google Cloud (Google managed) and on Microsoft Foundry (hosted on Anthropic). Microsoft Foundry (hosted on Azure) puts only Claude Haiku 4.5 in that tier. Wherever they are listed, these models interleave only when the deprecated extended thinking and the beta are both used.